Working through a help desk queue, Dolores finds a screenshot from a colleague whose editor runs an older Claude Code VS Code extension. Its wording follows this pattern:

```text
Unsupported platform: <platform>-<arch>. No compatible Claude Code binary found.
```

She wonders whether the colleague's computer can be helped at all. The text is the older form of a known error. Before v2.1.290, this was how the message appeared when the extension found no bundled copy of Claude Code built for the computer. The current wording names the needed build, as in `The Claude Code program for this computer, the Linux (linux-x64) build, could not be found.`

For this error, when the message doesn't say which build the extension holds, the fix is reinstalling the Claude Code extension from the Extensions view. Dolores can instead have the colleague set `claudeCode.claudeProcessWrapper` to a separately installed `claude` binary.